"An Opus model should surely be allowed to guide a Haiku model," reasoned the maker of a vegetable-garden planner running on `claude-haiku-5-5`. She named `claude-opus-4-6` as the helper and received `400 invalid_request_error`.

She was using the Claude API advisor tool (beta, header `anthropic-beta: advisor-tool-2026-03-01`), in which the request's model (the executor) consults the model named in the tool definition (the advisor). For a `claude-haiku-5-5` or `claude-sonnet-5` executor, neither `claude-opus-4-6` nor `claude-sonnet-4-6` is a valid advisor.

These two executors accept `claude-mythos-5-2`, `claude-fable-5-2`, `claude-mythos-5-1`, `claude-fable-5-1`, `claude-mythos-5`, `claude-fable-5`, `claude-opus-5-6`, `claude-sonnet-5-6`, `claude-opus-5-5`, `claude-opus-5`, `claude-opus-4-8`, `claude-opus-4-7`, `claude-sonnet-5-5`, `claude-sonnet-5`, or `claude-haiku-5-5`. Moving up one Opus version fixes her request:

```json
{"type": "advisor_20260301", "name": "advisor", "model": "claude-opus-4-7"}
```

Claude Opus 5.6 as advisor also requires that the organization meet its data retention requirement; otherwise use `claude-opus-5-5`.